**Questions and answers: models, speed, and tools in Claude Models on Google Cloud (Anthropic managed)**

Claude Models on Google Cloud (Anthropic managed) is an Anthropic-operated service that became generally available to Google Cloud customers on October 22, 2026.

**Which Claude models can customers use?**
The announcement listed Claude Fable 5.1, Opus 5.5, Sonnet 5.5, and Haiku 5.5. Anthropic added that new models arrive on the offering as they launch.

**Is there a faster option?**
Yes. Fast Mode on Claude Opus 5.5 is generally available on this offering. Anthropic says that it puts speed first and generates output tokens up to 2.5x faster.

**What kind of work is Fast Mode on Claude Opus 5.5 for?**
Anthropic names three uses: rapid iteration, live debugging, and interactive agents where faster output gives users a better experience.

**What does Fast Mode cost?**
On Claude Opus 5.5, the price is $40 per million output tokens and $8 per million input tokens.

**Is a development environment included?**
Customers get the Claude Console, which Anthropic provides for observing and managing agents with Claude. In the Console, teams can write prompts, configure agents, and run them on hosted environments. It also has tools for monitoring usage and costs and for managing access and security per workspace.

**When does Anthropic recommend the other offering instead?**
Anthropic says that Claude Models on Google Cloud (Google managed) remains the best choice in three cases: the customer needs Google Cloud as the data processor, has strict regional data residency requirements, or wants native Google Cloud integrations such as Model Armor or Agent Engine.